**Does a client assertion have to be minted specially for my Claude Platform OAuth app? I'm trying to understand what decides which JWTs get in.**

Your app's settings decide. In Claude Platform OAuth (beta), `auth.claude.com` accepts any JWT from your identity provider that matches the app's subject pattern and claim conditions. The general assertion rules still apply, such as the required claims and an allowed signing algorithm.

The subject pattern is matched against the `sub` claim, which holds your back end's subject, for example `workload:prod:claude-integration-backend`. A broad pattern admits every matching JWT that the provider issues. To accept fewer JWTs, narrow the subject pattern and the claim conditions in the app's client authentication settings.